A user asks for a stock's current price, a recent announcement, or facts about a company or product that may have changed. Someone else simply says to look something up. In each case the answer rests on information that is current, shifting, or outside what the model was trained on. Given such prompts on the Claude API, `claude-opus-5-6` and the other supported models call the web search tool, provided it is available in the request. News, rates, scores, statistics and changeable details about people belong to the same group.